**Q: I heard Hebbia runs its analysis on Claude. Is that right, and does it work from our own material?**

Yes on both points. Hebbia, the financial services AI platform for banking, investing, and advisory teams, states in its Claude Marketplace listing that Claude powers its analysis. According to the listing, this lets a team work through large volumes of documents and data "quickly and carefully."

On your second question, the listing says, "Everything stays grounded in your firm's own data, documents, and knowledge." So Hebbia describes Claude as the engine behind the analysis and the customer firm's own material as what that analysis is grounded in.